**Decision Guide: Where to Look in the Claude Marketplace**

The Claude Marketplace (claude.com/marketplace) sorts its offerings into three actions: add plugins, buy agents and products, and scale with service partners. The need determines where to start. Product descriptions here follow each listing's own claims.

**If the goal is to reach an everyday tool from Claude,** browse plugins, which connect apps, data and tools to Claude. A team that works in SharePoint, OneDrive, Outlook and Teams can access all four directly in Claude through the Microsoft 365 plugin.

**If the data lives in Salesforce,** look at Salesforce in Claude, a featured offering that brings Salesforce data and intelligence into conversations with Claude.

**If the goal is to purchase software from one of Anthropic's partners,** match the problem to the product:

- For building an AI software factory, Grok Build is the platform pitched for that purpose.
- For shipping and running production-grade AI agents across the entire app stack, Datadog Agent Observability is the listing to read.
- For finding, prioritizing and fixing vulnerabilities, Checkmarx offers Claude-powered agents aimed at security and engineering teams.
- For securing the software supply chain, Chainguard presents itself as a source for open source, built for engineers and AI agents.
- For securing AI agents from the data layer up, Cyera is the listed option.

**If the gap is expertise,** turn to service partners. These certified experts are consulting partners and system integrators from the Claude Partner Network. They help organizations build an AI strategy and then implement and scale Claude.